# A Capacity Ledger: Four Claude Opus 4.8 Requests Under Priority Tier

An organization with an existing Priority Tier commitment on the Claude API (new ones are no longer sold) has a fixed number of input and output tokens per minute. Tokens are deducted at burndown rates, which are weights that reflect the relative pricing of each token type. This ledger tracks four requests to `claude-opus-4-8`, each with 5,000 input tokens and 400 output tokens.

| Request | Input composition | Input deducted | Output deducted |
| --- | --- | --- | --- |
| A | 5,000 uncached | 5,000 | 400 |
| B | 4,000 written to cache (1-hour TTL), 1,000 uncached | 9,000 | 400 |
| C | 4,000 read from cache, 1,000 uncached | 1,400 | 400 |
| D | 5,000 uncached, `inference_geo: "us"` | 5,500 | 440 |

Request A shows the baseline of 1 token per token in both directions. In request B, each token written with a 1-hour TTL (time to live) counts as 2.00, giving 8,000 plus 1,000. With a 5-minute TTL the weight would be 1.25 and the total 6,000. Request C reads those tokens back at 0.1 each, so 4,000 tokens cost 400.

Request D uses US-only inference. Claude 4.6 and later models price it at 1.1x, and the deduction is accordingly 1.1 tokens for every input token and every output token.

Such a ledger is relevant only for the select models that support service tiers on the Claude API: `claude-fable-5`, `claude-opus-4-8`, `claude-opus-4-7`, `claude-opus-4-6`, `claude-opus-4-5-20251101`, `claude-sonnet-4-6` and `claude-haiku-4-5-20251001`. The 1.1 weight in row D is stated for Claude 4.6 and later models, a narrower group than that list.